Having Chat and Claude Cowork together across web, desktop, and mobile, with no need for an Owner to enable "Cowork in the cloud," is what Enterprise plans get from the unified Claude experience. Three kinds of organizations cannot use it yet: those with customer-managed encryption keys, those with zero data retention, and those on the HIPAA-ready configuration.